A circuit-board troubleshooting agent on Claude Mythos 5.2 collects microscope images and long test logs through its tools. As sessions grow, its code recompresses old images and truncates old logs, and requests begin failing with 400 errors.

Claude Mythos 5.2 has preserved thinking. Clearing, shortening or re-encoding something already sent makes the thinking after it invalid, and the request fails the prefix check. Downscaling an image or trimming a log has to happen before it is first sent.

For freeing space later, the Claude API offers context editing, which can clear old tool results together with any images inside them. The request includes `context_management` with an edit of type `clear_tool_uses_20250919`, and sends the beta header `context-management-2025-06-27`. The agent's own code keeps resending earlier messages exactly as they were.